# Case study: an MCP SDK contributor, one dispute and one nomination

Priya is a hypothetical contributor to the Model Context Protocol project. Her path follows SEP-2148, the MCP Contributor Ladder (created 2026-01-15, Final status).

Her work has been on the Python SDK, along with some improvements to testing infrastructure. Both count under code contributions, a recognized pathway to advancement that takes in SDK development (TypeScript, Python and others), testing infrastructure, and tooling and developer experience.

On one pull request, Priya and another contributor cannot agree on a technical approach, and the work is blocked. The escalation matrix sends a technical disagreement in a PR first to the Maintainer in scope, the person with operational responsibility for that area. A Core Maintainer is the second escalation, and the timeline is 5 business days. Had the argument come up in a Working Group, the WG Lead would have been the first stop, and in an Interest Group it would have been the IG Facilitator. The second escalation and the timeline are the same in all three settings. The Maintainer gives binding guidance and the PR moves on.

Some months later, a sponsor who has watched Priya's contributions nominates her for Member. The sponsor opens an issue using the nomination template, which either a nominee or a sponsor may do, and includes links to her contributions and the sponsor confirmations. A 7-day community review follows, during which others give input. The approving authority then reviews the nomination and decides in her favor. In the fourth and last step, Priya receives the access appropriate to the role and goes through onboarding.